**`thinking` and `effort` changes and the prompt cache**

Changing `thinking` or `effort` at the top level of a Claude API request always invalidates the messages cache, the tier of the prompt cache that holds conversation history. The effect on the other two tiers is model-specific: on models that render the thinking configuration ahead of tools and system, the tools cache and system cache are invalidated as well. Pin thinking and effort settings per route rather than varying them from one request to the next.